**`CLAUDE_CODE_MCP_SERVER_NAME`**

`CLAUDE_CODE_MCP_SERVER_NAME` is an environment variable that Claude Desktop on 3P normally sets when it runs the `headersHelper` script (which prints an auth header as JSON) of a `managedMcpServers` entry. Its value is the entry's `name`, which lets one script serve several servers. Put the variable in double quotes, compare it with the names you expect, and do not pass it to another command.

```sh
case "$CLAUDE_CODE_MCP_SERVER_NAME" in
  search-brave) echo '{"X-Subscription-Token": "<api key>"}' ;;
  search-exa)   echo '{"x-api-key": "<api key>"}' ;;
  *) exit 1 ;;
esac
```